"Who to follow" delta is the term that the Field monitor prompt in Claude Managed Agents uses for its list of people. Step 4 tells the agent to name those whose posts drove the most discussion during the lookback window, the period being scanned. Discussion is gauged by HN points, citations and RT velocity. The list is kept separate from the theme clusters that organize the digest's findings.